Claude 3.5 Sonnet's release was a decisive breakthrough for Graphite's AI code reviewer, according to Anthropic's Graphite case study. Alyssa Baum, Graphite's Lead AI Engineer, described the effect on the team's evaluations (evals): "Not only did our eval performance skyrocket, but it identified bugs in our test dataset that we hadn't even realized were bugs." Graphite then confirmed Claude's superior performance through A/B testing.